**Unpause Deployment on Claude Platform on AWS**

On Claude Platform on AWS, the beta Managed Agents endpoint Unpause Deployment is reached at a regional `aws-external-anthropic` host, and the request is signed with AWS SigV4 through curl's `--aws-sigv4` and `--user` options. Anthropic's example adds a session token header, a workspace ID header, and the version and beta headers:

```bash
curl https://aws-external-anthropic.$AWS_REGION.api.aws/v1/deployments/$DEPLOYMENT_ID/unpause \
    -X POST \
    -H 'anthropic-version: 2026-10-21' \
    -H 'anthropic-beta: managed-agents-2026-04-01' \
    --aws-sigv4 "aws:amz:$AWS_REGION:aws-external-anthropic" \
    --user "$AWS_ACCESS_KEY_ID:$AWS_SECRET_ACCESS_KEY" \
    -H "x-amz-security-token: $AWS_SESSION_TOKEN" \
    -H "anthropic-workspace-id: $ANTHROPIC_AWS_WORKSPACE_ID"
```